An exact comparison on the whole subject is the right way to identify a Google service account when a Cloud Run, Cloud Functions, App Engine, Compute Engine or GKE workload federates to the Claude API through Anthropic's Workload Identity Federation (WIF). Every digit of the account's numeric unique ID goes into the federation rule. Prefix matching is ruled out for Google tokens, because the ID has no stable prefix, so `subject_prefix` stays unused. The field that receives the full ID, for example `"sub": "104892101234567890123"`, is `claims.sub`.